Output from a remote job may be absent from a project after it's moved into Claude. The likely reason is that Claude produced the file without saving it as an artifact or placing it in one of the user's folders. Files of that kind get cleared by the standalone Claude Science app and aren't part of the move. Check the cluster or server that ran the job, since any results remaining there can still be copied.